`group.display_name` is a poor basis for deciding which rate limit group a Claude model belongs to, because an entry from the Rate Limits API can include models that the label leaves unnamed. Anthropic's example organization response shows the case: the group labeled "Claude Opus 5.5" also lists `claude-opus-5-6`, so Claude Opus 5.6 shares that group's limits with Claude Opus 5.5. Membership is given by `models`.

```json
"group": {
  "type": "model_group",
  "id": "rlg_01Hq7YkP3mZ9dTwRx4cVbN2s",
  "display_name": "Claude Opus 5.5"
},
"models": ["claude-opus-5-5", "claude-opus-5-6"]
```